A genealogy research service wants each family-tree job in its own container, with the agent keeping notes between jobs, and has to decide what the container image runs. In Claude Managed Agents self-hosted environments, persistent notes are memory stores, and the `ant` CLI worker does not mount them. The image is therefore built around the SDK worker (Python, TypeScript or Go) instead of `ant beta:worker run`. Its entrypoint constructs `EnvironmentWorker` and calls `handle_item()`, which services one already-claimed work item. In Python:

```python
async with AsyncAnthropic() as client:
    await EnvironmentWorker(client, workdir="/workspace").handle_item()
```

The call takes no arguments because the forwarded `ANTHROPIC_*` variables supply the session, work and environment IDs, and `ANTHROPIC_WORK_SECRET` supplies the per-session secret. A real entrypoint also wires SIGTERM and SIGINT to cancellation. Claiming work remains a host job, done by `ant beta:worker poll --on-work` or the SDK poller.